**Our organization definitely has the Compliance API switched on, yet Get Review Item says `api_key_not_restricted_to_organization`. How can that be?**

The trouble is the parent organization. On `GET /v1/compliance/review/items/{item_id}` in the Claude API's beta Compliance API, a 400 with `api_key_not_restricted_to_organization` in `error.details.error_code` means that your API key covers every organization under a parent, and that parent has the Compliance API turned off.

To fix it, create a new key in the same organization where your current key was created, which has the Compliance API on. If you're shown the option "Only this organization" while creating the key, choose it. Then retry the call using the new key.